Darnell builds internal tooling for a university's software group. His developers already have tools where they track their work, and he does not want security results to sit in one more place that nobody opens.

Claude Security, in the beta version Anthropic announced on October 21, 2026, has two kinds of connection that apply to him. First, findings, the issues that Claude Security reports, reach a team's own tools through an API, which is the route for getting them into the systems Darnell maintains. Second, Claude Security is available as an MCP connector, a way of connecting it by MCP, in two places: claude.ai and Claude Code. Developers in his group who work in either product have that option. The version was released in public beta for Claude Enterprise customers.